The Enterprise Admin Console, Anthropic's browser-based home for Claude Desktop 3P configuration, leaves out some settings. Bootstrap keys are not available in it, and neither are settings that only make sense on the device, such as disabling claude.ai sign-in. The console also can't hold four specific keys: `modelCatalogEnabled`, `modelCatalogUrl`, `deploymentDisplaySubtitle`, and `deploymentLogo`.